**Managed settings as the home for a hard-to-edit hook**

Managed settings, the settings an organization deploys to Claude Code, can hold a hook directly. Moving a hook out of a force-enabled plugin and into the managed settings where `allowManagedHooksOnly` is set makes the hook as hard to edit as those settings are. The protection has a limit: a developer with admin rights on the machine can still change them. If the hook runs a script, place that script on each machine in a directory that only an administrator can write to, parent directories included.